**Q: First time using code execution on the Claude API with my own loop. Does the server remember the sandbox between requests, or is that my job?**

Carrying it forward is your job in a manual loop. The container is the sandbox where Claude's code runs. As soon as a response includes a `container`, whether from code execution or from the web tools' dynamic filtering, store its `container.id` and send the most recent one as the `container` parameter on every later request. In Python:

```python
response = client.messages.create(
    model="claude-opus-5-6", max_tokens=16000, messages=messages,
    tools=tools, container=last_container_id
)
```

If you leave it out when resuming a `pause_turn` response (one where the server-side tool loop reached its iteration limit), the turn runs in a new container, and files written before the pause are gone.